Suppose a job needs 150,000 Claude requests processed asynchronously. That is too many for one submission to the Message Batches API, which caps a single batch at 100,000 requests or 256 MB, so the job has to be split across at least two batches. A set of fewer but very large requests can reach the 256 MB ceiling first.